**Someone joined our engineering RBAC group halfway through the month. If I filter the per-user token report by that group, does their whole month count?**

Only the days of membership count. On the legacy Claude Enterprise endpoint `GET /v1/organizations/analytics/user_usage_report`, the `rbac_group_ids[]` filter matches a row when the user belonged to any of the listed groups on the UTC day the usage occurred. Usage from days before your colleague belonged to the group doesn't match that group's filter. Usage with no group attribution never matches.

The filter accepts either tagged RBAC group IDs (`rbac_group_...`) or bare group UUIDs, up to 100 items. It cannot be combined with grouping by `claude_tag_user_id`.